An interrupted protocol session does not have to begin again from nothing. Restarting picks the work up automatically from the last completed step, and the opening screen tells the user where things stand: the name of the intervention, whether it is a device or a drug, which steps are done and which step comes next. That status appears only when `waypoints/intervention_metadata.json` is present. This resume behavior is part of the clinical-trial-protocol-skill in Anthropic's anthropics/life-sciences GitHub repository.